Out of the box, a self-hosted Claude Managed Agents server takes no Git repositories at all, because no Git host is allowed by default. Each host must be listed by its exact name, and a subdomain needs its own entry since there are no wildcards. A bare hostname permits port 443, whereas an entry such as `git.example.com:8443` permits only port 8443. This allowlist is the setting `git.allowed_hostnames`, whose environment variable is `CMA_GIT__ALLOWED_HOSTNAMES`.